**Q: I'm new to this and I see two kinds of MCP tunnel setup mentioned. How do I know which one I want?**

An MCP tunnel connects Claude to a Model Context Protocol (MCP) server inside your private network, and it works with two products: Claude Platform and Claude Enterprise. Pick the product where you want to use the private server.

If the server will be used by an app or agent that you build with the Messages API or Claude Managed Agents, choose Claude Platform, where tunnels are in research preview. If your organization's members will use the server while working in claude.ai, choose Claude Enterprise, where tunnels are available. Needing the server in both places means getting access and setting up a tunnel for each product.